Someone defining an agent has several decisions to make: which model it uses, what its system prompt says, which MCP servers it connects to, which tools it gets and which skills are attached. A guided form takes these in turn and provides a full-width editor for the system prompt. That form is the agent builder in the Claude Console, the beta visual interface for Claude Managed Agents.